**Is there a typed class for Claude's wait tool, or must I write raw JSON? Asking for C#, PHP and Rust services.**

All three SDKs provide a `WaitTool20261101` type. The wait tool is part of async tools on the Claude Messages API and has to be declared in `tools`. Claude calls it when it has nothing left to do or say until a slow tool's result arrives, and your application does the waiting. Each line below sets a 600-second maximum.

C#, inside a `List<ToolUnion>`:

```csharp
new WaitTool20261101 { MaxWaitSeconds = 600 }
```

PHP, where the full class name is `Anthropic\Messages\WaitTool20261101`:

```php
WaitTool20261101::with(maxWaitSeconds: 600)
```

Rust, as a chained call:

```rust
.add_tool(WaitTool20261101::new().max_wait_seconds(600))
```

Async tools need no beta header.